Years ago, someone configured a ferry-ticket kiosk's Claude calls to use a multi-region endpoint, and the setting has been forgotten since. The team is now finishing a migration from Claude Models on Google Cloud (Google managed) to Claude Models on Google Cloud (Anthropic managed), the Claude API run by Anthropic and reached through a Google Cloud project.

That old setting earns a line on the checklist. Anyone using a multi-region or regional endpoint today should check which location the Anthropic managed offering uses.

Testing is the final step, and it has an order. Run a test request to confirm that the setup works, and then run the kiosk's own code. A permission error points to troubleshooting the account setup. Before production traffic from the kiosks moves over, check the rate limits for Claude Models on Google Cloud (Anthropic managed).